**The Skills toggle under the HIPAA configuration**

The Skills toggle turns off when a Claude organization's Primary Owner applies the HIPAA configuration to Claude Code (local mode) and Cowork (local mode). Once an Owner turns Skills back on, any skill that a member turns on in Claude is also available in that member's Cowork and Code tab sessions. This availability comes with a warning: skills are not covered under the organization's BAA.